**Our analytics team keeps everything in Snowflake. Am I right that Claude's Data plugin can query it directly, so I'm not copying results back and forth all day?**

Yes. The Data plugin for Claude, from the Claude plugin marketplace, lets you connect a data warehouse, and Snowflake is one of those named, along with Databricks and BigQuery. Any SQL-compatible database can also be connected. Once that connection is in place, Claude runs queries against the warehouse directly, explores its schemas (the tables and columns that it holds), and iterates on an analysis end-to-end. The direct querying depends on having made the connection.